**FSIG's role in SEPs**

The Financial Services Interest Group (FSIG) in the Model Context Protocol (MCP) community provides input to SEPs, the proposals associated with standards-track protocol changes. Working with relevant Working Groups (WGs), it contributes problem statements, use cases, implementation experience and draft proposals. FSIG does not sponsor SEPs independently, and it does not substitute for a WG's delegated role in technical decision-making and delivery. Its exploratory solutions and extensions may still inform what a WG does.